A trade journalist covering legal technology wants to report accurately how Anthropic's models scored when a legal AI company tested them on lawyers' tasks. The relevant test is BigLaw Bench, the proprietary benchmark that Harvey uses to measure an AI's ability to complete real-world legal tasks. Harvey reported that Claude achieved one of the highest performance scores on it. Niko Grupen, Harvey's Head of Applied AI, put it this way in Anthropic's case study on Harvey: "We found that Claude is one of the highest performing models on our evaluations." The journalist should keep two details intact. The wording is "one of the highest," and the finding is Harvey's own, from a benchmark that Harvey owns. The evaluation took place when Harvey was assessing models for the expansion of its platform.